A developer at a legal-document company has a connector that saves PDFs from Claude into client folders. When a folder is full, she wants Claude to tell the user why, before any bytes move.

Her remote MCP server uses the experimental File Uploads and Downloads extension (`io.modelcontextprotocol/files`), which may have breaking changes. In an upload, Claude first calls the tool with only the file's details, such as its name, type and size. That first call is where she refuses. The server returns a result with `resultType` set to `"complete"`, `isError: true`, and one sentence in `content` that the user can act on, such as "This folder is full; free up space or choose another folder."

The same refusal applies in two more cases: when two files in the call share an `id`, and when a file carries `data` that the server doesn't accept.